**risk-assessment**

`risk-assessment` is a skill that comes with the Operations plugin for Claude. It identifies, assesses, and mitigates operational risks. Trigger phrases, the wording in a user's request that calls for the skill, are given on the plugin's marketplace page and include "what are the risks", "risk assessment", "risk register", and "what could go wrong".